The context step of Claude Academy's use case "Create a volunteer management system" lists what to give Claude: the organization's name, mission and program overview; specific volunteer roles and responsibilities; current volunteer numbers and the populations served; training requirements and background check policies; any existing branding, logos or style guides; communication preferences and organizational culture; and current background check providers. This information lets Claude match the volunteer infrastructure to the organization's needs and brand. The worked example supplies PDFs of an organizational overview and of a volunteer handbook with role descriptions.